The Financial Services Interest Group (FSIG) is a Model Context Protocol (MCP) community group that brings together participants from regulated financial institutions to identify shared adoption and interoperability problems. Membership is open to anyone. A person joins by entering the `#financial-services-ig` channel on the MCP Contributors Discord, which is also the channel where the group's Facilitators collect agenda suggestions before meetings.